For work on marketing data and its fields, one Claude plugin supplies six tools whose names refer to preparing data, querying it, getting dimension values, and searching or mutating fields: `prepare_data`, `query_data`, `get_dimension_values`, `search_fields`, `mutate_fields` and `apply_field_mutation`. Alongside them sit `list_guides` and `search_tools`. The plugin that offers this set is Funnel, listed in the Claude marketplace on claude.com.